# Troubleshooting change review in Claude Code

**The `/diff` viewer of uncommitted changes lists no test files.** When the viewer opens as a panel beside the conversation, it hides test files and generated files. Click their count line to reveal them, then click a file to jump to it. If the viewer opened above the prompt instead, navigate with the up and down arrows and open a file with Enter.

**A package install survived a rewind.** Running `/rewind` (or pressing Esc twice on an empty prompt), picking the prompt behind the change and choosing **Restore code and conversation** undoes the change, with a limit: files modified only by shell commands Claude ran are left as they are. A file that Claude already edited with its file editing tools in the conversation is treated differently, because rolling back also undoes what shell commands did to it afterward.

**Claude replied inline when asked for a review.** A plain request such as "Review the changes you just made. Report problems; don't fix anything yet." can start the same clean-context review as `/code-review`. If Claude answers inline instead, run `/code-review` yourself.

**A review finding looks wrong.** A reviewer reading changes cold can miss things. Suppose `/code-review` says this example JavaScript function ignores spaces:

```javascript
function isValidEmail(input) {
  if (typeof input !== "string") return false;

  const value = input.trim();
  return value.includes("@");
}
```

Quote the finding back and request another look:

```
You reported that isValidEmail doesn't trim spaces, but line 4 calls trim(). Check again and tell me whether the finding stands.
```